To save time, Lin's audit tool stores its place when listing a service account's workspaces and resumes from there the next morning. It usually works, but after a colleague did some cleanup overnight, the saved position was rejected, and Lin wants to know which changes cause that.

The saved position is a `page` cursor for List Workspaces For Service Account, a beta organization endpoint of the Claude API, taken from an earlier response's `next_page`. Three events make such a cursor stop matching: the membership is removed, the workspace is deleted, or the service account is archived. After any of them, sending the cursor returns a 400 invalid-request error. Lin's tool should then restart from the first page of `GET /v1/organizations/service_accounts/{service_account_id}/workspaces`. The endpoint needs an OAuth access token with the `org:admin` scope and does not accept Admin API keys.